Housekeeping managers at a hotel group will log in before Claude Enterprise can query the room-status MCP server, and the login service accepts traffic only from a short list of known addresses. The developer has routed the MCP server through an MCP tunnel and asks whether the login service needs anything.

It may need its own route, meaning a name-to-URL entry in the tunnel's configs. For OAuth sign-in through a tunnel, the authorization server gets a route in two cases: it is inside your network, or its source-IP allowlist blocks Anthropic. If the hotel's list blocks Anthropic, the second case applies.

On Docker Compose, add it like any other route, under `routes` in `config/mcp-proxy.yaml` and by name under `servers` in `config/tunnel-client.yaml`, and make sure `upstream.allowed_ips` covers it.

```yaml
routes:
  rooms: http://10.0.12.7:9000
  auth: http://10.0.12.9:8080
```